**`./scripts/lint` and `./scripts/format` in anthropic-sdk-python**

`./scripts/lint` runs five checks on anthropic-sdk-python, the official Python SDK for the Claude API: ruff, a dependency-cap check, pyright in strict mode, mypy and an `import anthropic` smoke test. Its companion `./scripts/format` runs `ruff format` and `ruff check --fix`. The format script also reaches into documentation, where it formats the code blocks in `README.md` and `api.md`.